To see which workspaces belong to an organization's telemetry destination, a Rust program sends `GET /v1/organizations/telemetry_destinations/{destination_id}/workspaces` and receives a `Page<BetaTelemetryDestinationWorkspace>`. The Anthropic Rust SDK makes this request through `list(WorkspaceListParams)`, which sits next to `add` and `remove`. Those three methods make up the beta resource `client.beta().organization().telemetry_destinations().workspaces()`.

```rust
let workspaces = client.beta().organization().telemetry_destinations().workspaces();
// params: WorkspaceListParams
workspaces.list(params).await
```